**When a Slack channel's Claude Tag agent ID changes**

Deleting and recreating a Slack channel changes its Claude Tag agent ID, the agent being Claude's identity in that channel. Sharing the channel with another workspace in your Enterprise Grid, or ending that sharing, may change the ID as well. This matters if your gateway (the service that checks Claude's identity tokens before calling your internal systems) admits only specific agents by their full subjects. After such a change, copy the subject from the channel's **Advanced** tab and update the gateway's explicit subject list.